**Compliance API: Activity Feed versus remote session transcripts**

The Compliance API exposes data that follows a retention model of its own, outside Anthropic's legacy zero data retention (Legacy ZDR) and HIPAA arrangements. Periods vary by kind of data. The Activity Feed retains data for 6 years. Remote session transcripts, which come from Cowork in the cloud and Claude Tag, have no default retention period.